**Q: An `auth` line in my MCP tunnel client's `doctor` output starts with `FAIL` (Claude Enterprise, behind an HTTP forward proxy). I'm about to open a ticket with our network team. Anything to try first?**

Rerun the same `doctor` command before you change anything. The `auth` check tests the connection, and a deployment at Anthropic can make it fail briefly.

If the second run also shows `FAIL`, check the forward proxy's address and the forward proxy's settings, including the rule that it sets no time or size limit on the connection. Also look up the message among the tunnel client errors. After the fix, run `doctor` again. Both `relay.anthropic.com` hostnames need an `auth` line that starts with `OK` and a `path` line that names the forward proxy.